# Worked example: pinning an MCP tool list in Python

This example uses the Anthropic Python SDK, `claude-opus-5-6` and the beta MCP connector, which links Messages API requests to remote Model Context Protocol (MCP) servers. Pinning means supplying a server's tool list yourself. It needs the `mcp-client-2026-09-15` or `mcp-client-2026-11-21` beta.

**Step 1: send an unpinned request.** The `mcp_toolset` entry names the server and has no `tools` field, so the API asks the server what it offers.

```python
import anthropic

client = anthropic.Anthropic()

mcp_servers = [{
    "type": "url",
    "url": "https://example-server.modelcontextprotocol.io/sse",
    "name": "example-mcp",
    "authorization_token": "YOUR_TOKEN",
}]
messages = [{"role": "user", "content": "What tools do you have available?"}]

first = client.beta.messages.create(
    model="claude-opus-5-6",
    max_tokens=1024,
    betas=["mcp-client-2026-09-15"],
    mcp_servers=mcp_servers,
    tools=[{"type": "mcp_toolset", "mcp_server_name": "example-mcp"}],
    messages=messages,
)
```

**Step 2: find the listing.** The server's answer is recorded in an `mcp_tool_listing` block. Search on `type` rather than indexing `content[0]`.

```python
listing = next(block for block in first.content if block.type == "mcp_tool_listing")
```

**Step 3: repeat the request with the list copied in.** Each pinned entry needs three values: `name`, spelled as the server lists it with no server name attached, `description` and `input_schema`.

```python
second = client.beta.messages.create(
    model="claude-opus-5-6",
    max_tokens=1024,
    betas=["mcp-client-2026-09-15"],
    mcp_servers=mcp_servers,
    tools=[{
        "type": "mcp_toolset",
        "mcp_server_name": "example-mcp",
        "tools": [
            {
                "name": tool.name,
                "description": tool.description,
                "input_schema": tool.input_schema,
            }
            for tool in listing.tools
        ],
    }],
    messages=messages,
)
print([block.type for block in second.content])
```

**Result.** The printed types include no `mcp_tool_listing`, because the API skipped asking `example-mcp` for its tools. The toolset now consists of exactly the copied entries. If it also sets `default_config` (settings for all tools) or `configs` (per-tool overrides), those are applied to the pinned entries.